Linking to a resource is preferred over writing out a full explanation inside a reply to a GitHub issue on Anthropic's claude-cookbooks repository. Drafts are also supposed to avoid over-explaining and to avoid being overly apologetic. Claude gets these directions from the Response Tone Guidelines, a short list in the `review-issue` command file, `.claude/commands/review-issue.md`.